**Design note: where Claude Desktop configuration lives in a Claude for Government rollout**

Configuration reaches Claude Desktop from two places: the device, and the Config page of the Claude for Government web portal.

**On the device.** The bootstrap address, which points the app at Claude for Government, is set here. During a single-machine pilot it is typed by hand: with the app open and signed out, the administrator enables Developer Mode in the Help menu, opens Configure Third-Party Inference in the Developer menu, selects Source, enters the address, and applies the changes without altering the other settings. Reopening that window later gives access to Export, which makes files for the agency's device management system.

At fleet scale, the bootstrap address and the settings that keep the app on Claude for Government are pushed as device policy. macOS takes them in a configuration profile and Windows in machine policy. They carry no secrets. Delivering them ahead of the app means that users land directly on the organization sign-in screen. A profile change calls for fully quitting and reopening the app.

**On the Config page.** Agency settings arrive at sign-in. A short Claude Desktop banner makes a convenient probe of this path, since it should show in the app once a user has signed in.

**In both places.** Update control spans the two when the agency distributes app updates itself. The administrator blocks automatic updates on Config, locks that setting, and also adds the profile key given in the Claude for Government documentation. An agency that does not distribute updates itself leaves automatic updates on.